A Python developer may need to reach Claude through Microsoft Foundry, Amazon Bedrock or Claude Platform on AWS, or through Claude Models on Google Cloud in either its Google managed or its Anthropic managed form. The same developer may want synchronous calls in one program, async calls in another and streamed output in a third. One library covers all of these platforms and calling styles for the Claude API: the Anthropic Python SDK.